Claude Code's VS Code integration gained new tools in version 2.1.345. They let Claude see the user's recent terminal commands together with their output, and list the tabs that the user has open. These tools are subject to permission rules: a rule can make each one ask before it is used, or can turn it off.